**Tool search and the cached prefix**

Tool search is what Anthropic recommends for dynamic tool discovery in Claude API applications that use prompt caching. It appends without breaking the cache. That property matters because tools sit in the cached prefix of a request, the leading portion stored in the prompt cache, and adding or removing a tool invalidates it. The recommendation appears under the principle "Carefully manage tools" in Anthropic's April 2, 2026 article on agent harness design.